**Test plan: three probes to run against `claude-opus-5-6` in staging**

Each probe below sends one request to Claude Opus 5.6 and compares the result with the expected behavior. Run those that match the model being replaced.

**Probe 1: input plus output larger than the window (from Claude Opus 4.1).** Send an input that fits the context window, with `max_tokens` (`maxTokens` in Java and PHP, `MaxTokens` in C# and Go) set high enough that the sum exceeds it.
*Old result:* Claude Opus 4.1 returns a 400 error if the `model-context-window-exceeded-2025-08-26` beta header is absent.
*Expected result:* Claude Opus 5.6 accepts the request. Should the response fill the window, its stop reason is `model_context_window_exceeded`, and the application must handle it.

**Probe 2: an uncertain MCP server name.** Send a request through the MCP connector with the name in question.
*Expected result:* either success, or a 400 error that lists the naming rules.
*Fix for new conversations:* rename the server in `mcp_servers` (`mcpServers` in Java and PHP, `McpServers` in C#, `MCPServers` in Go) and in `tools` (`Tools` in C# and Go). Running conversations also need the name changed in the `mcp_tool_use` blocks that are sent back.

**Probe 3: an oversized batch request (from Claude Opus 5.5, 5, 4.8, 4.7 or 4.6, or Claude Sonnet 5.5 or 5).** Submit a batch request with `max_tokens` above 128,000 and the `output-300k-2026-03-24` beta header.
*Expected result:* an error, header or not.
*Fix:* request at most 128,000 tokens.